**Metaprompt and the related testing recipes**

Metaprompt is a prompt engineering tool in the Claude Cookbook, dated March 2024. It generates starting prompts for a task, which solves the blank-page problem of having nothing to begin from. Two other recipes address testing. "Generate synthetic test data for your prompt template" (August 2024) creates synthetic test cases for Claude prompt templates, and "Building evals" (March 2024) builds evaluation systems that measure Claude's performance on key metrics.